Some managed Kubernetes distributions allocate the Service CIDR outside the RFC1918 private ranges, so an upstream MCP server there can resolve to an address that the proxy of an MCP tunnel (research preview on Claude Platform) will not dial by default. Any upstream resolving outside RFC1918 triggers the proxy log line `IP validation failed: <ip> is not a private address`. A legitimate range can be listed in `upstream.allowed_ips`, which replaces the default ranges when set. Avoid `0.0.0.0/0` outside local testing, since it disables SSRF (server-side request forgery) protection entirely.